Adding `max_age` to an authorization request, or setting `prompt=login`, will not send a person through Claude's sign-in a second time when an app uses signing in with Claude (beta). What the app can do is look up the moment of that person's most recent sign-in. That information is in the `auth_time` claim.